After a genealogy research app moved from the Claude API to Vertex AI, every request failed with a complaint about an unknown `display` value. The model, Claude Opus 5.5, had not changed, but the beta value had been lost in the port. The app sets `thinking.display: "updates"`, a beta option of the thinking configuration, and without `thinking-display-updates-2026-08-18` the value `"updates"` is rejected as unknown.

Restoring that beta value, passed in the way the target platform expects, is the fix. The option is in beta on all five platforms: the Claude API, Claude Platform on AWS, Amazon Bedrock, Vertex AI and Microsoft Foundry.

It applies to Claude Fable 5.2, Mythos 5.2, Fable 5.1, Mythos 5.1, Fable 5, Opus 5.6, Opus 5.5, Sonnet 5.6 and Sonnet 5.5 (with adaptive thinking).